When Claude Cowork shows "RPC error: process with name already running", one listed remedy is to find the orphaned session processes (leftover processes belonging to a session) and clear them away. A plugin in the Claude marketplace is described as fixing the bug in exactly that manner, through detection followed by clearing. Its name is Cowork Session Fixer.